The LSEG Connector is a Claude marketplace entry on claude.com, where it appears under the short name "LSEG" with an "Add to Claude" option. LSEG stands for London Stock Exchange Group. According to the listing, the connector gives real-time access to LSEG's financial market data ecosystem, and that access spans asset classes and domains.